Oluwaseun, a platform engineer at a video game studio, has an administrator-level key for his company's Claude organization. He plans to use it to script the setup that lets workloads get access through their own identities, and he wonders whether it is the right credential.

It is not. In the Claude API's beta reference, the federation issuer and federation rule endpoints, which belong to workload identity federation (WIF), do not accept Admin API keys. They sit under these paths:

```
/v1/organizations/federation_issuers
/v1/organizations/federation_rules
```

Each of these endpoints requires an OAuth access token with the `org:admin` scope. The requirement covers read calls such as list and get as well as create, update and archive. Oluwaseun can obtain the token from `ant auth login --scope org:admin` or from a workload identity federation rule.